An internal help contact is set by a Claude Team or Enterprise organization for its own members, naming the in-house person or team to ask about access, seats, and managed features. For someone who belongs to more than one organization, Settings > Account displays the contact of whichever organization they are currently using.